"Set a clear goal for you and for the AI," the goal-setting lesson in Claude Academy's AI Fluency for Scientists (beta), closes with one key takeaway. If you feel that you are going around in circles with AI, take some time to reflect on your goals, and make sure that they are the right ones.